**Choosing a route for a Claude Code plugin by audience**

Start by asking who will use the plugin. If the answer is only you, pass `--plugin-dir` to load it or keep it in your skills directory. If two or three coworkers need that single plugin, handing over its directory or a `.zip` archive is enough. If the general public is the audience, the route is a submission to Anthropic's directory. In each of those cases you can skip building your own plugin marketplace, the `.claude-plugin/marketplace.json` catalog meant for a group you choose.